# Worked example: following a CI alert through a one-way Claude Code channel

Claude Code channels, in research preview, are MCP servers that push events into a session. This example follows one alert through a TypeScript webhook channel that runs on Bun and listens on port 8788.

**Before the alert.** When the server connects, Claude Code gives Claude the server's `instructions` string as context:

```ts
instructions: 'Events from the webhook channel arrive as <channel source="webhook" ...>. They are one-way: read them and act, no reply expected.',
```

The string names the events to expect and says that no reply is wanted.

**The alert.** A POST stands in for the CI system:

```bash
curl -X POST localhost:8788 -d "build failed on main: https://ci.example.com/run/1234"
```

**The push.** The HTTP handler reads the request `req` and calls the MCP server instance `mcp`:

```ts
const body = await req.text()
await mcp.notification({
  method: 'notifications/claude/channel',
  params: {
    content: body,
    meta: { path: new URL(req.url).pathname, method: req.method },
  },
})
```

That call explains why the listener and the MCP server share a process: the handler must be able to reach `mcp`. Separate modules are possible as the project grows.

**What Claude receives.** The event appears as a `<channel>` tag. Its body is the `content` value, here the build failure text. The two `meta` keys turn into attributes, which gives `path="/"` and `method="POST"` for this request.

**If replies were needed.** This channel is one-way, so it forwards events for Claude to act on and sends nothing back. A two-way channel, such as a chat bridge, also exposes a reply tool that Claude uses to send messages. Its `instructions` would then tell Claude to reply and explain how to route each reply.